**Q: What happens in Claude Code if one of my connected services wants me to log in right in the middle of Claude using it?**

You get asked to sign in. Version 2.1.349 of Claude Code, Anthropic's agentic coding tool, added a sign-in prompt for this case. It appears when the service asks for authentication during a tool call, that is, while Claude is using one of the service's tools. Two kinds of service can trigger the prompt: an MCP server and a claude.ai connector.